# Troubleshooting: "Screen reader mode is off: project settings can't turn it on"

**Symptom.** You start Claude Code in a project, expecting the plain, labeled text of screen reader mode, and the startup output says:

```text
Screen reader mode is off: project settings can't turn it on
```

**Cause.** The project requested screen reader mode, and nothing else is turning it on. Claude Code does not accept that request from a project. In `.claude/settings.json` and `.claude/settings.local.json`, it disregards the `axScreenReader` key, and it also disregards a `CLAUDE_AX_SCREEN_READER` value placed under `env`. The value makes no difference, so editing it in those two files will not enable the mode.

**Fix.** Enable the mode from outside the project, using any one of these:

1. Launch with the flag: `claude --ax-screen-reader`.
2. Set `CLAUDE_AX_SCREEN_READER` to `1` in your shell, then start Claude Code from that shell.
3. Add `"axScreenReader": true` to your user settings file and restart Claude Code.

**Check the result.** Once the mode is on, a confirmation replaces the warning as the first line of output. Its ending matches the fix you chose:

| Fix | First line printed |
| :- | :- |
| Flag | `[Screen Reader Mode: on via flag]` |
| Shell variable | `[Screen Reader Mode: on via env]` |
| User settings | `[Screen Reader Mode: on via settings]` |

If you chose the third fix and still see the warning, confirm that the key went into your user settings file and that you restarted Claude Code.